Priya, a platform engineer, is setting up a private endpoint through which her team's Claude Code sessions will reach Amazon Bedrock. Before she launches any container, she wants to know where to read its audit trail and its error messages.

The endpoint is Claude apps gateway, and it writes both its audit events and its operational logs to stderr, so one log destination holds both. Anthropic's worked AWS example for ECS Fargate, which is a starting point for customer-managed infrastructure rather than a supported production deployment, sends that stream to the CloudWatch log group `/ecs/claude-gateway`. Priya creates the cluster and the log group together:

```bash
aws ecs create-cluster --cluster-name claude-gateway
aws logs create-log-group --log-group-name /ecs/claude-gateway
```

The task definition then names this group in its `awslogs` options. Retention takes a separate call, and CloudWatch keeps the logs forever without it.